**Can a mocked MCP tool reject bad arguments? I assume a violation would just send Claude an error so it can retry.**

A mock can validate arguments, but the consequence is stricter than that. In Claude Code plugin evals (`claude plugin eval`), a mock file accepts an `expect` frontmatter key, unset by default. A call that violates it aborts the run with score 0, and the run is reported as `aborted` along with the server, the tool and the reason.

`expect` is a map from dotted input paths to a rule. Each rule can be:

- a type name such as `string`, `number`, `boolean`, `array` or `object`
- a `/regex/`
- a literal value
- a list of allowed literals

If you want Claude to receive a tool error, that is a separate key: `error: true` on a `fixed` mock.